Early in a chat, an analyst tells her team's briefing agent that she cares only about the fourth quarter. The agent hands the research to a worker agent, and the findings come back covering the whole year. The developer on call wonders why the worker ignored her.

The worker never saw her remark. In the Claude Agent SDK for Python, a sub-agent (a worker defined with `AgentDefinition`) has no access to the conversation history. It sees only the prompt passed to the `Task` tool. The main agent is the one that sees the whole history.

Anything from the conversation that the sub-agent needs therefore has to appear in that prompt:

```python
Task(subagent_type="researcher", prompt="Find Tinplate Merchant Systems recent product announcements and Q4 financials")
```

Since the main agent makes this call, the developer should check the prompt it passed.